Binder Gauntlet, the de novo miniprotein binder design guide in Anthropic's anthropics/life-sciences repository, specifies how the results of its final pass are reported. That pass, step 6, runs the selected designs through a held-out structure predictor, one not used in steps 3–5. Its numbers go into the report next to the numbers from screening, and the disagreement between the two sets is stated. The step catalogue attributes this requirement to section 9 of the guide, the part that explains what good looks like and what to check by hand.